Managing who belongs to a Zoom Phone call pickup group involves three API operations, and each has its own granular OAuth scope. Seeing the members requires `phone:read:call_pickup_group_member`, putting members into the group requires `phone:write:call_pickup_group_member`, and taking them out requires `phone:delete:call_pickup_group_member`. All three are written with either an `:admin` or a `:master` ending. The Zoom plugin built by a partner in the anthropics/knowledge-work-plugins repository lists these in its Group Call Pickup table, where membership falls under the `call_pickup_group_member` resource.